On a freshly set up Ubuntu workstation, Nadia asks Claude Code to summarize a few pages from the middle of a long vendor manual. The attempt stops with `pdftoppm is not installed`.

Claude Code's Read tool reads PDFs longer than 10 pages in page ranges, and when such a read fails with this message, the remedy is to install poppler-utils for the platform. On Debian and Ubuntu, Nadia runs:

```bash
apt-get install poppler-utils
```

A colleague on macOS would run:

```bash
brew install poppler
```

On Windows and other platforms, the fix is to install a poppler build that puts `pdftoppm` on the `PATH`. With the package in place, Nadia can ask Claude for the same pages again.